**How to finish a clearance run in the ip-legal plugin**

These steps describe how the `clearance` skill (`/ip-legal:clearance`, the first-pass trademark triage in Anthropic's claude-for-legal repository) directs Claude to deliver its memo.

1. **Write for a fast read.** The tone should be crisp, concrete and honest about scope. Within ten seconds the lawyer should know what the triage found, what it didn't, and what has to happen before anyone adopts the mark. Hedging prose is left out, because the guardrail at the top of the memo and the "this skill does not conclude" line on confusion already mark the scope.

2. **End with the decision tree.** The `## Outputs` part of the plugin's CLAUDE.md defines a next-steps decision tree with five default branches: draft the X, escalate, get more facts, watch and wait, something else. Claude adapts them to what the triage just produced, as they are a starting point and not a lock-in. The lawyer chooses among them.

3. **Save the file.** When matter workspaces are enabled and a matter is active, the memo goes here, and one line is appended to that matter's `history.md`:

```
~/.claude/plugins/config/claude-for-legal/ip-legal/matters/<matter-slug>/outputs/clearance-<mark-slug>-YYYY-MM-DD.md
```

   In every other case it goes here, and Claude tells the user the path:

```
~/.claude/plugins/config/claude-for-legal/ip-legal/outputs/clearance-<mark-slug>-YYYY-MM-DD.md
```

4. **Keep it internal.** The memo is internal research and is not to be quoted to customers, counterparties or the press. It is privileged only if the work-product header at its top applies.